**A key test that fails from a laptop**

Priya, a platform engineer, tests her team's proxy key from her laptop, sees it fail, and assumes the key is dead. Her laptop is the wrong place for this test.

With the self-hosted Agent Proxy for Claude Code, the Anthropic API and the Agent Proxy key should be checked from the proxy's own machine. The reason is `allowed_source_cidrs`, an address list on the environment. It can limit the environment to the outbound addresses it names, such as the proxy's and an orchestrator's. A laptop that isn't on the list says little about the key.

Priya should repeat her checks on the proxy's machine. If an address needs to join the list, she asks the organization admin who set it, or she contacts her Anthropic account team.